OpenAI SDK compatibility is Anthropic's way of letting a developer use Claude through the OpenAI SDK surface. It is one of Anthropic's libraries and integrations, which expose Claude through another framework's API and not through the Claude Messages API directly. Nothing in that category is a general-purpose Messages API client. A developer who needs one should use an Anthropic client SDK, such as the Python or TypeScript SDK.